**Keeping the prompt cache through a long tool run**

A build or test run can take longer than the prompt cache lives. With async tools on the Claude Messages API, no request is open while your application leaves Claude's wait call unanswered, and the cache is lost if the wait outlasts its lifetime. To prevent that, take the request whose response contained the wait call and resend it ahead of the expiry. The technique isn't available to every request. The resent copy carries this setting:

```json
"max_tokens": 0
```